A data-pipeline assistant starts a nightly import that hangs. Its developer had configured a 10-minute cap on pauses and expected the platform to wake the conversation. An hour later, nothing has happened.

The assistant uses async tools on the Messages API (Claude Opus 4.8 and newer), which let a slow call be answered as running while its outcome comes later. Claude pauses by calling the wait tool, which he declared this way:

```json
{ "type": "wait_20261101", "name": "wait", "max_wait_seconds": 600 }
```

`max_wait_seconds` is the longest that one wait can last, but the API only tells Claude the number. It doesn't enforce it. During a wait, the API keeps no connection open and measures no timeout. Applying the limit is the application's job, so he needs his own timer that stops holding the `wait` call at 600 seconds and answers it.